The manager of a small studio has linked Claude to the sample library his composer uses and now assumes that linking the team's 3D software will bring the same kind of search. That assumption is wrong. Claude's creative-tool connectors, which link Claude to outside applications, have no single shared function. According to the Claude changelog, what each one does depends on the tool.

The differences are large. The Splice connector searches a catalog of royalty-free samples. The Autodesk Fusion connector creates and modifies 3D models in conversation and needs a Fusion subscription. The Blender connector offers a natural-language way into Blender's Python API and documentation. The full set covers Ableton, Adobe for creativity, Affinity by Canva, Autodesk Fusion, Blender, Resolume Arena and Wire, SketchUp, and Splice, so the manager should check each connector's own description separately.